**Q: My MCP server is slow to accept new sessions. If I load test it over 50 connections with the Inspector, will that setup time inflate the p99 of my tool calls?**

**A:** It won't. With the MCP Inspector's `--load-connections <n>`, which opens `n` independent connections to an HTTP or SSE server, every connection opens before the clock starts. Setup is therefore excluded from call latency. The connect times are still measured, and they appear separately in the summary under `connections.connectMs`:

```json
"connectMs": { "min": 8.2, "mean": 21.7, "p50": 19.4, "p90": 33.0, "p95": 38.1, "p99": 41.8, "p999": 41.8, "max": 41.8 }
```

Read that block to see how slow session setup is, and read the call latency figures for the tool itself.